Omar coordinates deliveries for a bakery supplier. He loses track of which messages he still owes an answer, and each day he fills in a spreadsheet that his manager would rather read as a report. He wants to watch someone handle chores like these with Claude before trying it himself.

The live demos planned for the webinar "Connectors: put Claude to work in the tools you use every day" matched both chores. Anthropic and its partner Andela scheduled the session for December 18, 2026, and its demos included finding the emails still waiting on the user's reply and turning a daily spreadsheet into a report. All demo data is fictional. Connectors link Claude to email, calendar, files and chat, and attendees were set to take home a one-week challenge: put a connector to work on a task of their own.